A team lead at a museum is sketching how a visitor kiosk will answer "What time is it?" using Claude and a clock function. Her whiteboard shows one request and one answer, and she suspects some steps are missing.

Tool use with Claude's Messages API follows five steps:

1. Send the user message to Claude with the tool schema, the JSON description of the function passed in `tools`.
2. Receive a multi-block assistant message containing text and tool use.
3. Extract the tool call information and execute the function.
4. Send the tool result back to Claude with the complete message history.
5. Receive the final response from Claude.

Her design therefore needs two requests, at steps 1 and 4. The second carries the full history because Claude doesn't store conversations, and each step requires careful handling of the message structure to keep the conversation continuous.